Smaller engineering teams moving faster while still meeting enterprise customers' security standards is a benefit that a claude.com case study attributes to an AI-driven software development lifecycle. In that lifecycle, Claude takes part in engineering work beginning with specification and continuing through implementation and review. It was developed for internal product work by the team at Cogent, a startup that builds security agents.